An engineer at a real-estate firm wants buyers to join a standard full-page Zoom call from a listing page, and he is unsure which setup calls come first. For Client View, the full-page option of the Zoom Meeting SDK for Web, the Zoom plugin's web reference in Anthropic's knowledge-work-plugins repository lays out this order:

```javascript
import { ZoomMtg } from '@zoom/meetingsdk';

console.log(ZoomMtg.checkSystemRequirements());

ZoomMtg.preLoadWasm();
ZoomMtg.prepareWebSDK();

ZoomMtg.init({
  leaveUrl: '/meeting-ended',
  success: () => {
    ZoomMtg.join({
      meetingNumber: '123456789',
      userName: 'User Name',
      signature: signature,
    });
  },
  error: (err) => console.error('Init error:', err)
});
```

System requirements are checked first. `preLoadWasm()` then preloads WebAssembly for faster init, and `prepareWebSDK()` follows it. `ZoomMtg.init()` comes next, and `ZoomMtg.join()` is called inside init's `success` callback, so joining starts once initialization has succeeded. The snippet above leaves out some of the example's init and join options.